Controllers at a car-wash chain sit on flaky site links. Now and then the maintenance assistant asks a bay for its soap level, no reply arrives, and the request simply sits there.

The assistant runs on Claude Managed Agents (beta), with a self-hosted sandbox worker wrapping the chain's MCP (Model Context Protocol) server as custom tools. Setting a timeout on the MCP client gives a faster and clearer failure: a hung tool call becomes an error result instead of a stalled call. In Python (`mcp` 1.24 or later for `streamable_http_client`), pass `read_timeout_seconds` to `ClientSession`:

```python
from datetime import timedelta
from mcp import ClientSession
from mcp.client.streamable_http import streamable_http_client

async with (
    streamable_http_client(MCP_SERVER_URL) as (read, write, _),
    ClientSession(
        read, write, read_timeout_seconds=timedelta(seconds=60)
    ) as mcp_session,
):
    await mcp_session.initialize()
```

`MCP_SERVER_URL` is the server's address. Open this session at startup and keep it for the life of the worker.